`check-mail` and the startup log answer separate questions about email on self-hosted Claude Managed Agents. The `check-mail` command sends a test email and says whether the SMTP server accepted it. Run it once per recipient, replacing `user@example.com`, with the `docker compose exec` or `kubectl exec` prefix and binary path for your deployment:

```bash
cma-server check-mail -config /etc/cma-server/config.yaml -to user@example.com
```

The startup log confirms that the servers use the settings when it contains `risk detection digest email: on`.